**Choosing the method that displays video in a Zoom web session**

A developer putting video on the page in a custom Zoom Video SDK for Web app should avoid `renderVideo()`. That is the advice of the Zoom plugin's video-sdk/web skill, which also applies it to troubleshooting: when video is not showing, the skill sends the reader to its Video Rendering example. The method it prescribes there in place of `renderVideo()` is `attachVideo()`.